`nextPageToken` is the variable that drives pagination in the CSV export example from the usage reporting guide of the Zoom plugin for Claude. It starts as `null`. Inside a `do...while` loop, each call to Zoom's meetings report appends `response.data.meetings` to an array and then sets the variable from `response.data.next_page_token`. The loop ends once a response returns no token.

```javascript
const meetings = [];
let nextPageToken = null;

do {
  const response = await axios.get(
    'https://api.zoom.us/v2/report/users/me/meetings',
    {
      params: { from: fromDate, to: toDate, page_size: 300, next_page_token: nextPageToken },
      headers: { 'Authorization': `Bearer ${accessToken}` }
    }
  );

  meetings.push(...response.data.meetings);
  nextPageToken = response.data.next_page_token;
} while (nextPageToken);
```